Some eval questions have a single response that Claude's output must reproduce exactly. For others, whoever grades the output is helped by seeing what a perfect reply looks like, so that the score rests on a comparison. One term covers both kinds of reference in "Building evals", the Claude Cookbook recipe from March 3, 2024: the "golden answer", which is either a required exact match or an ideal example for the grader.